Why did Claude answer differently in March? A developer at a cookware brand wants to see which project instructions accompanied each conversation, and currently asks project owners to remember.

Compliance API remote session transcripts, available to Claude Enterprise organizations, can help. In Claude Tag and the new projects experience, a `text` block can contain a `<session-context nonce="...">` tag that holds instructions and context for the session, such as a project's instructions and memory. It usually opens the first `user` message, and it can be the whole message. Its closing tag repeats the `nonce` attribute, so a parser that expects a bare closing tag will miss the end.

Two limits apply. The transcript can leave out some or all of the text between tags that Anthropic added, with no field marking the omission. A person can also type the tag into a message, so its presence doesn't prove who wrote the text.